A high school technology teacher wants a simple comparison to show students why AI systems need a common way to plug into other software. Her class remembers drawers full of mismatched chargers.

Anthropic uses that very picture for the Model Context Protocol (MCP), calling it "USB-C for LLMs", where LLMs are large language models. Before USB-C, each gadget had its own cable: Lightning for iPhone, micro-USB for Android, and proprietary connectors for cameras. USB-C offered one universal connector for phones, laptops and other devices, and connectivity became seamless as more devices adopted it. MCP, an open standard, does the equivalent job for AI by providing a universal format through which LLMs connect with external systems. The teacher can map each old cable to a one-off integration and USB-C to the shared format.